Can manual edits to Claude's Slack settings be shut out while scripts carry on updating them? Mostly, yes. Claude Tag has a mode that leaves API requests unblocked, so code calling the Claude Tag API (a beta for Claude Enterprise organizations only) still runs. The same mode keeps people from switching Claude on by hand and prevents most, though not all, manual changes between one version-control sync and the next. It is called read-only mode, and turning it on is a request for an organization owner.